# Which usage field to read on a Claude Agent SDK result message

A result message from `query()` offers three accounting fields: `usage`, `total_cost_usd`, and `modelUsage` (named `model_usage` in the Python SDK). The choice depends on the question being asked.

**How many tokens did the whole agent tree use, subagents included?** Read `modelUsage` or `model_usage`. It counts subagent requests together with the top-level loop and splits the figures by model. Avoid `usage` here: it covers the top-level agent loop only and falls short as soon as the agent delegates to a subagent.

**What did the call cost in total?** Read `total_cost_usd`, a client-side estimate that also includes subagent requests.

**What did the main loop use in one turn of a conversation?** In streaming input mode, where one `query()` call carries multiple user turns and each produces a result, `usage` answers this. It is limited to that turn and omits any subagents the turn ran.

**What has a streaming call spent so far?** Both `total_cost_usd` and `modelUsage` accumulate over the call and include spend restored from a resumed session. Provided the app has sent no `/clear`, `/reset` or `/new`, take the newest result and don't add results together.

**Is background subagent work included?** In single message input mode, Claude Code waits for background subagents that are still running when the final turn ends. When they finish, the last result's `total_cost_usd`, `duration_api_ms` and `modelUsage` (or `model_usage`) include their work. When Claude Code stops them first, for example at the wait cap, those same fields can leave out what they spent after the final turn.